Storage first, enrollment second: that is the order of the last two steps when a company serving Claude through Amazon Bedrock brings one of its customers onto Enterprise Frontier Safeguards (EFS). Both steps act on the customer's own Bedrock project, whose ID is held in `PROJECT_ID`. Recording the bucket and key is the job of `aws bedrock put-project-data-retention-storage`. Switching EFS on for the project is then done with `put-trusted-access-program-project-enrollment`:

```bash
aws bedrock put-trusted-access-program-project-enrollment \
  --program-identifier anthropic-efs \
  --project-identifier "$PROJECT_ID" \
  --opt-in enabled \
  --region us-east-1
```